A team administrator has no interest in building applications. Her job is keeping the company's discussion areas tidy and watching over the jobs that run on a schedule, and she asks whether an integration offers anything for that.

The Type plugin for Claude, which connects Claude to the shared team workspace Type, lists eight tools beyond its `type_apps_*` group. One is `type_auth_status`. Three are automation tools: `type_automations_history`, `type_automations_status` and `type_automations_test`. Four are channel tools: `type_channels_archive`, `type_channels_create`, `type_channels_list` and `type_channels_merge`. The Claude marketplace listing says that work in Type stays organized in Spaces and Channels and that users can set up recurring workflows in their workspace, so the channel and automation groups are the ones closest to the administrator's duties.